The operations lead at a company selling a Claude-powered travel booking assistant suggests connecting the staff organization to the customer-facing one as a trial, then disconnecting if it proves awkward. Today, different people administer each organization.

Linking for Enterprise Frontier Safeguards (EFS), a beta feature on Claude Platform, can't serve as a trial. The staff organization is called the internal organization, and its link to the organization carrying customers' traffic can't be undone. This holds whether the company creates a new internal organization or links an existing one.

The link also changes who can act. Afterward, only a person who is an admin of all the linked organizations can make changes in the Verification Portal. At the travel company, someone who administers just one of the two organizations couldn't make portal changes after linking.